A travel-planning app has an agent that launches fare searches lasting several minutes and keeps chatting while they run. The developer is considering putting these conversations on message threads, and she assumes data retention will stay the same as today.

Her agent uses async tools on the Claude Messages API, answering each search call with a `tool_result` whose `status` is `"running"` and sending the fares later. Async tools are eligible for zero data retention (ZDR), subject to restrictions for Covered Models, and add no storage of their own without a thread. Message threads are a different matter because they aren't ZDR eligible. On a thread, the thread's own retention covers the entire conversation, including tool calls that are still running. If she adopts threads, that retention governs her fare searches too; the no-added-storage condition holds only without a thread.